**Portability of Claude's reasoning across accounts and clouds**

A conversation stored as data looks fully portable, but the thinking blocks inside it carry conditions. On Claude models that run the prefix check, preserved thinking determines whether a block sent back from an earlier turn can be used. A block depends on the content that preceded it and on the model. For some models it depends on the account as well.

The feature is widely available. It is stable on Microsoft Foundry, on both the Google managed and Anthropic managed forms of Claude Models on Google Cloud, on Claude Platform on AWS, on Amazon Bedrock including `bedrock-runtime`, and on the Claude API. Nine models support it: `claude-haiku-5-5`, `claude-sonnet-5-5`, `claude-sonnet-5-6`, `claude-opus-5-5`, `claude-opus-5-6`, `claude-mythos-5-1`, `claude-mythos-5-2`, `claude-fable-5-1` and `claude-fable-5-2`.

Support on two platforms doesn't mean that a block travels between them. Six of the nine models write account-bound blocks: Claude Opus 5.6, Claude Sonnet 5.6, Claude Sonnet 5.5, Claude Haiku 5.5, Claude Fable 5.2 and Claude Mythos 5.2. Their thinking works in the account that produced it or in a linked account, and nowhere else. Each platform has its own meaning for "your account", so the boundary has to be checked platform by platform.

The application's part in a move is small. A change of account or cloud platform is handled as a model switch would be, and the full history continues to be sent. Users of Claude Code and the Claude Agent SDK face one further outcome, because a conversation from another organization can get a 403 error there.